`enabled` is the boolean inside the optional `citations` object of a Claude API `search_result` block, the block that carries developer content for Claude to cite. It is off unless set, so each block needs `"citations": {"enabled": true}` to produce citations. The value has to be uniform: all search results in one request must use the same setting.

```json
{
  "type": "search_result",
  "source": "https://docs.example.com/billing",
  "title": "Billing FAQ",
  "content": [{"type": "text", "text": "Invoices are issued monthly."}],
  "citations": {"enabled": true}
}
```